Anneke is scheduling a meeting to settle which company applications Claude may reach in her firm's Claude Enterprise rollout. The invitation covers the drive, wiki and tracker. A developer replies asking whether anyone will decide which sites Claude Code can contact, and Anneke had filed that as a separate engineering topic for next month.

It belongs on the same agenda. Connectors, which link Claude to other applications, answer the question of what Claude can reach. Claude Code's network reach is that same question applied to the network. It is defined by the allowed domains in Claude Code's managed settings, which the organization's platform lead sets. Anneke should invite the platform lead and raise the allowed domains in the same conversation as the connector list.